**Spotting the start of an organization bulk deletion**

The initiation of a bulk deletion for an organization leaves an entry among the compliance activities available from the Claude API. Calling `GET /v1/compliance/activities` returns those activities as a paginated list, and a caller should keep paging until `has_more` is `false`, since a page can hold fewer than `limit` activities. The entry marking that the bulk deletion was initiated is an `OrgBulkDeleteInitiated` object with the type string `org_bulk_delete_initiated`.